# How to fetch a chat's messages with the Compliance API and page through them

Get chat messages, part of Anthropic's Compliance API, returns the message history and file metadata of one chat. Its path is `GET /v1/compliance/apps/chats/{claude_chat_id}/messages`, where the chat ID is a tagged ID such as `claude_chat_abc123`.

**1. Send the request.** Put the compliance API key in the `Authorization` header as a Bearer token:

```bash
curl https://api.anthropic.com/v1/compliance/apps/chats/$CLAUDE_CHAT_ID/messages \
    -H 'anthropic-version: 2026-10-21' \
    -H "Authorization: Bearer $ANTHROPIC_COMPLIANCE_API_KEY"
```

**2. Read the chat's own fields.** Next to the `chat_messages` array, the response describes the chat with `id`, `name`, `created_at`, `updated_at`, `deleted_at`, `href`, `model`, `organization_uuid`, `project_id`, `tags` and `user`. The `href` value is the URL that opens the chat in claude.ai, and `project_id` can be null. A deleted chat has its deletion timestamp in `deleted_at` and an empty `name`.

**3. Sort out who sent each message.** Every item in `chat_messages` carries a `role`, which is either `"user"` or `"assistant"`.

**4. Page when more messages remain.** Leaving out `limit` returns the full result set in one response, and `limit` accepts values from 1 to 1000. The `has_more` flag, false by default, says whether messages exist beyond the current set. To move forwards, send the response's `last_id` as `after_id`:

```bash
curl -G https://api.anthropic.com/v1/compliance/apps/chats/$CLAUDE_CHAT_ID/messages \
    --data-urlencode "after_id=$LAST_ID" \
    --data-urlencode "limit=100" \
    -H 'anthropic-version: 2026-10-21' \
    -H "Authorization: Bearer $ANTHROPIC_COMPLIANCE_API_KEY"
```

To move backwards, send `first_id` as `before_id` instead. Pass both cursors along unchanged. They are opaque strings whose format may change without notice, so a client should not parse or interpret them.